**Q: I'd love to have people talk into their browser mic and watch text show up, using Zoom Scribe. I'm new to audio work, so how should I structure that?**

Model it as repeated short uploads instead of a long-lived stream, because Scribe is file-oriented. The Scribe skill in the partner-built Zoom plugin (`anthropics/knowledge-work-plugins`) calls this pseudo-streaming and recommends five steps:

1. Capture the browser's microphone audio with `MediaRecorder`.
2. Flush short chunks to your backend.
3. Submit each chunk through the async fast-mode wrapper. Fast mode is Scribe's `POST /transcribe` path.
4. Poll by request ID.
5. Append the transcript chunks in order.

The skill limits this pattern to a lightweight browser demo or a rough incremental transcript, and says it is not the preferred production design for live audio capture.